A newly hired DevOps engineer isn't sure which monitoring and paging tools the assistant in her team's Slack channel can actually see. The first step of Anthropic's On-Call Kit setup (anthropics/oncall-kit), Phase 0, called Discover, settles that question. Claude enumerates the connections attached to the channel and probes read access on each one. The output is a file named `STACK.md`, which maps each abstract capability, such as metrics, logs, the pager or the code host, to the real tool the channel has connected. The kit's skills refer to capabilities rather than vendors, so this file ties them to her stack. The phase ends at a gate: a human confirms the capability map. She reads `STACK.md`, checks that it matches reality, and only after her approval does setup move on to Phase 1.